**`temperature`, `top_p`, `top_k`: what takes their place**

None of these three Claude API request parameters has a successor parameter. API version `2026-10-21` removed all of them, and Anthropic's recommended replacement has two parts: omit them from the request, and use prompting to guide the model's behavior. Sending any of the three under that version returns a 400 error. Dropping them also avoids the 400 that earlier API versions return for non-default values on Claude 4.7 and later models and Claude Mythos Preview.